An engineering director hears that one of her groups launched a big product far ahead of schedule, yet no other group knows how it was done. She wants the lesson to travel.

DoorDash co-founder Andy Fang described a similar situation in an "Office Hours with Boris Cherny" conversation. He said that, working with AI, DoorDash shaved the timelines of some massive products by more than half and pulled their launch dates in significantly. The company looks for the pockets where such results appear, asks the people involved what they did that was so successful, and gets them to publish written artifacts explaining it.

Fang gave his reasons for preferring writing earlier in the conversation. A written artifact can be shared with the entire company, and agents can pick it up and learn from it too. The director could ask her group to write down what worked and circulate it.